Authentication and URL change from platform to platform when creating a user profile, but the versioning in Anthropic's curl examples stays constant. Whether the request goes to the direct Claude API, to Claude Platform on AWS or to Google Cloud (Anthropic managed), it leaves out `anthropic-beta` entirely, even though `POST /v1/user_profiles` is listed among the beta endpoints. The one versioning header that every Create User Profile example carries is `anthropic-version`, set to `2026-10-21`.